**What do I give up by leaving `CLAUDE.md` in `system` for sessions already underway?**

*Others can edit it, but I'd like to keep Claude's reasoning.*

You can keep `system` and the opening message as last sent and append each new version as a `tool_use` / `tool_result` pair. Thinking produced since those two last changed is kept. The cost: the old text remains where Claude reads it as an instruction.

If either changed earlier in the conversation, also send `"drop_block"` as `thinking.block_binding.prefix_mismatch_behavior` (beta `thinking-binding-controls-2026-08-01`), which drops invalidated thinking blocks instead of failing the request and needs `adaptive` thinking.

This option is closed when the text holds a secret, injected text or personal data you must delete. That has to be removed.